**Your agent is paused and you aren't an administrator (self-hosted Managed Agents)**

Two kinds of pause are out of a regular user's hands on a self-hosted Claude Managed Agents server: one applied by risk detection, the feature that reviews sessions and can pause agents automatically, and one applied by an administrator. Lifting either takes an administrator, so send the request there. Should the agent's page lack the control altogether, check whether the server has risk detection turned off. The control in question is labeled **Resume**.